Claude for Outlook, the Claude add-in for Microsoft Outlook, can connect through an LLM gateway, which routes requests to the organization's chosen provider. On a gateway with the default `gateway_api_format: anthropic`, the IT team fixes failing messages or a missing model menu in four steps: serve a supported model under an ID that Outlook accepts, list that ID in the `GET /v1/models` response, allow users' tokens to call it, and have users reopen the Claude pane. Accepted IDs include `claude-opus-4-7` for Claude Opus 4.7 and other supported models' Anthropic model IDs, such as `claude-opus-5`.